**I want an admin screen in our PHP app that shows why Claude turned a request down. Do I have to dig the reason out of the reply text?**

There's no need to parse prose. When a Claude API response has `stopReason` equal to `'refusal'`, it includes a structured `stopDetails` object with a `category` and an `explanation`. Confirm the stop reason, confirm that the object isn't null, and then read the two fields:

```php
if ($message->stopReason === 'refusal' && $message->stopDetails !== null) {
    $row = [
        'category' => $message->stopDetails->category,
        'explanation' => $message->stopDetails->explanation,
    ];
}
```

Here `$message` is the response returned by the PHP SDK's `create()` call. The `category` itself can be null, so give that column on your screen a placeholder.